Rendering in the Zoom Video SDK is event-driven, according to the session lifecycle reference in the partner-built Zoom plugin, found in Anthropic's knowledge-work-plugins repository. The reference tells developers to make sure that an app does three things. It should listen for join/leave events, it should listen for peer video state changes, and it should attach or detach video elements when peers start or stop video. This corresponds to step five of the reference's canonical session order, in which the app starts audio/video and renders based on events.